**Do I need a new key after the Compliance API was turned off and on?**

*Someone disabled the Compliance API last week, and my job that reads connector requests through the Admin API lost access. They're re-enabling it tomorrow. Is my key's `read:compliance_org_data` scope dead for good?*

The loss lasts only as long as Anthropic's Compliance API is off. During that time, keys can't use `read:compliance_org_data` to read plugins, connectors, or connector requests through the Admin API. After the Compliance API is back on, keys can read all three again, so your job should be able to resume tomorrow.

Other effects of the off period are permanent. Activity Feed events that weren't recorded can't be recovered, and neither can local session transcripts that went uncaptured for Claude Enterprise organizations.